`files.data` holds the entries from a session-scoped `client.beta.files.list` call in the Python SDK for Claude Managed Agents (beta). A download loop walks it and skips entries whose `downloadable` is false, since mounted input files are listed as well. Each remaining file is fetched by ID with `client.beta.files.download` and saved with `write_to_file`. The local path is built from `f.id` because `f.filename` is untrusted.

```python
files = client.beta.files.list(
    scope_id=session.id,
    betas=["managed-agents-2026-04-01"],
)
for f in files.data:
    if not f.downloadable:
        continue
    file_content = client.beta.files.download(f.id)
    out_path = os.path.join(out_dir, f.id)
    file_content.write_to_file(out_path)
```